A marketer who has a finished quarter of campaign numbers and must decide where next quarter's money goes needs two answers: which channels performed best and worst, and how much budget to move between them. Claude can produce both from uploaded campaign data. Claude Academy teaches this workflow in its marketing use case named "Analyze campaign performance," listed as a task of roughly 10 minutes.